Two settings can control how much the Anthropic TypeScript SDK logs, one in the environment and one in code, and the one in code wins if both are present. The environment variable is `ANTHROPIC_LOG`, and the client option that takes precedence is `logLevel`.

```typescript
const client = new Anthropic({ logLevel: "info" }); // overrides ANTHROPIC_LOG
```

Whichever you use, treat the output as a debugging aid and nothing more, since releases may alter both what the messages say and how they are formatted.